**Partner pregnancies and registries in the clinical-trial-protocol skill**

Anthropic's clinical-trial-protocol skill, which generates clinical trial protocols for drugs or medical devices, includes partner pregnancies in the pregnancy reporting text it drafts (protocol Section 8.3.9). Male participants must report it if a partner becomes pregnant during the study. The sponsor is told within 24 hours, and the pregnancy is followed to its outcome. Where a pregnancy registry exists for the intervention, the participant is given information about it and encouraged to take part, though participation is voluntary.